When an application fetches a session, lists resources or opens a stream in Claude Managed Agents, each of those requests counts toward one per-organization figure of 1,200 requests per minute. A dashboard that polls with retrieve calls and also makes stream requests should count both kinds against that number. In the Managed Agents beta, it is the rate limit for read endpoints.